Marco is testing several Claude models for a language-tutoring app. He changed only the model between runs, left everything else unset, and labeled the results table "same settings." A colleague doubts that the label is true.

The colleague is right. Effort, the setting that trades cost against intelligence on a request, has a default that depends on the model:

| Model | Default effort |
| --- | --- |
| Claude Sonnet 5.5 | `high` |
| Claude Fable 5.1 | `high` |
| Claude Fable 5.2 | `high` on the Messages API |
| Claude Opus 5.5 | `medium` |
| Claude Haiku 5.5 | `medium` |

Marco's Sonnet 5.5 run used `high` while his Opus 5.5 run used `medium`. He should record the effort level beside each model in the table and price each pairing of model and effort per completed tutoring task.